A mail filter at a pet-adoption bio writer forwards anything from Anthropic to the support channel, in the hope of catching shelters that disconnect their billing. After a month the channel is empty, although two shelters have left.

Linked billing, the beta Claude Platform OAuth feature that charges usage to a customer's Claude organization, doesn't report a customer's unlink to the developer. There is no webhook event and no email. The app has to check periodically whether each shelter is still linked, at an interval that the developer decides.

Messages in the other direction are also the app's job, because Anthropic doesn't guarantee that an email is sent or delivered. Whenever the developer unlinks a shelter, the app should tell that shelter itself. It shouldn't rely on an email from Anthropic to tell a shelter that it's linked.